**Q: Why can't I call `users().create(...)` in the Anthropic Rust SDK? Workspaces have a `create`, so I expected organization users to have one as well.**

The beta resource `client.beta().organization().users()` has no `create` method. Its read and edit methods work on existing users. `retrieve(UserRetrieveParams)` sends `GET /v1/organizations/users/{user_id}`, and `update(UserUpdateParams)` sends POST to the same path; both return `BetaOrganizationUser`. `list(UserListParams)` sends `GET /v1/organizations/users` and returns `Page<BetaOrganizationUser>`.

Organization invites are a separate resource, `client.beta().organization().invites()`, and that one does have `create(InviteCreateParams)`.

```rust
// params: UserRetrieveParams -> BetaOrganizationUser
client.beta().organization().users().retrieve(params).await
```